**Gateway base URL** is the model inference address that Claude Desktop shows in its **Apply settings from your organization?** window after a Claude for Government sign-in on a manually configured machine. If the address isn't on the agency's Claude for Government host, do not click **Allow**. Reopen the configuration window from the **Developer** menu, go to **Source**, and correct **Bootstrap config URL**. Then click **Apply Changes** and **Save & Restart** so the app relaunches with the corrected address.